**Switched-on tools in a Claude for Government tool policy**

A switched-on tool in a Claude for Government connector's **Tool policy** is available on Claude Desktop, but it needs approval every time Claude uses it. Members are not offered a lasting approval for it. The tool's permission control is locked, and hovering over the control shows **Permission set by your admin**. Tools with the **Widget tool** badge are the exception: when switched on, Claude Desktop treats them like unlisted tools.